**Moving new credential secrets from the database to a secret manager**

Out of the box, a self-hosted Claude Managed Agents server puts the secrets of vault credentials (the credentials kept for its agents) in its own database. An operator who would rather hold them in AWS Secrets Manager, Google Cloud Secret Manager, HashiCorp Vault or Azure Key Vault reserves a name prefix there for the server. From then on, every new vault credential has its secret written under that prefix, while the database stores only a reference. The switch is a `secret_store` section added to the server's settings file.